When someone clicks a button inside a Zoom Team Chat chatbot message, Zoom posts a webhook to the bot's server describing the click. The button itself appears as an `actionItem` object with a `text` (for example `"Approve"`) and a `value` (for example `"approve"`), and the payload also carries `accountId`, `toJid`, `messageId` and `userName`. In the Zoom plugin's Team Chat webhook guide (partner-built, kept in Anthropic's knowledge-work-plugins repository), the event that delivers this data is `interactive_message_actions`.